Unexplained patterns keep showing up in an oceanography group's hydrophone recordings, and nobody has a working theory. The group's programmer is wiring Claude Fable 5.2 into an analysis notebook to explore hypotheses. They will run it a few times a month and can wait as long as each answer takes.

This is a fit for `max`, the top `effort` level. Effort sets how much the model thinks and how many tokens and how much time a turn uses. Open-ended problems such as scientific discovery and mathematics are the most reasonable use of `max` on Claude Fable 5.2. In general, the level exists for measuring the model's ceiling or for the rare task where time and tokens don't matter.

Set `effort` to `max` for the hypothesis runs only. Turns there are slow and use many more tokens than at `xhigh`, and gains above `high` are uneven and task-dependent.